# How to see fewer permission prompts in Claude Code

Claude Code shows a permission prompt before certain tool calls. Version 2.1.111 (April 16, 2026) made several changes that bear on how often those prompts appear.

**1. Check the installed version.** The changes below arrived in 2.1.111.

```
claude --version
```

**2. Know which commands stopped prompting.** That release removed the prompt for read-only bash commands that contain glob patterns, such as `ls *.ts`. It did the same for commands that start with `cd <project-dir> &&`.

**3. Get an allowlist proposal.** The release added a skill for the prompts that remained:

```
/less-permission-prompts
```

As introduced, the skill scanned transcripts for Bash and MCP tool calls that were both common and read-only. From those it proposed a prioritized allowlist for `.claude/settings.json`.

**4. On Windows, recheck rules that contain drive letters.** Version 2.1.111 made permission rules with drive-letter paths correctly root-anchored. It also began to recognize two paths as the same path when the case of the drive letter was their only difference.

**5. Drop the old auto mode flag.** On April 16, 2026, auto mode stopped requiring `--enable-auto-mode`, so the flag was no longer needed at launch. The same release opened auto mode to Max subscribers, on the condition that they were using Claude Opus 4.7.